For better performance when an app paints images in Zoom Layers API immersive mode, the Zoom plugin in anthropics/knowledge-work-plugins gives two tips. Complex backgrounds should be rendered ahead of time onto a canvas, and updates should be batched so that few calls are made to the image method, `zoomSdk.drawImage`. The plugin's podcast layout, for instance, paints a gradient and a title on one canvas and then draws the result once:

```javascript
ctx.fillRect(0, 0, 1280, 720);
ctx.fillText('The Zoom Podcast', 640, 60);
const imageData = ctx.getImageData(0, 0, 1280, 720);
await zoomSdk.drawImage({ imageData, x: 0, y: 0, zIndex: 0 });
```